`InputRequiredResult` is the reply type that carries server-to-client interactions in Model Context Protocol (MCP) specification version 2026-07-28, as part of the Multi Round-Trip Requests pattern. It matters for the stdio transport, where the client runs the server as a subprocess, because a stdio server MUST NOT write JSON-RPC requests to `stdout`. The interaction travels inside a reply of this type and never as a request from the server.